One helper function builds every request for a pharmacy-technician exam-prep site. It was written for the live tutor, which runs `claude-fable-5-2` and names a second model to take over after a safety refusal:

```python
client.beta.messages.create(
    model="claude-fable-5-2",
    max_tokens=16000,
    betas=["server-side-fallback-2026-07-01"],
    fallbacks=[{"model": "claude-opus-4-8"}],
    messages=[{"role": "user", "content": question}],
)
```

When the developer reuses the helper to generate a bank of practice questions through the Batches API, the requests are turned away.

The cause is `fallbacks`. This beta parameter of the Claude API re-runs a declined request on the fallback model within the same call, and the Batches API rejects it. The helper needs two paths: the Python tutor calls keep `fallbacks`, and batched requests omit it. Since fallbacks are opt-in, a request without them that Claude refuses simply stops, so the code reading batch output should look for `stop_reason: "refusal"`.